When a PowerPoint file has to be changed at the level of its underlying XML (the OOXML format), the Pitch Agent in Anthropic's anthropics/financial-services repository has a set of patterns to consult. They are intended for looking things up and making targeted changes, and building elements wholesale from them is outside their purpose. These patterns make up the "PowerPoint XML Reference" of the pitch-deck skill, stored at `plugins/agent-plugins/pitch-agent/skills/pitch-deck/reference/xml-reference.md`.